**Token totals in the Claude Console**

*Need input vs. output token counts for my Claude API usage. Where?*

Open the Usage page in the Claude Console at platform.claude.com/usage. It has a chart of input and output token counts, and its usage statistics give the total input tokens and total output tokens. Those totals reflect whichever filters you have selected, so check the selectors before quoting a number. With one model and one API key chosen, the totals cover only that combination. For a broader figure, pick "All Models" and view data for all keys. The page is visible to the Developer, Billing, and Admin roles.